A snapshot test fails in a ski resort's lift-report project: the agent settings that come back contain a field the developer never sent. She suspects her serializer.

The serializer is fine. In Claude Managed Agents, an entry in the `configs` array of `agent_toolset_20260401` selects a built-in tool by `name`, such as `grep` or `web_search`. The entry also has a `type` with the same value. Requests may omit it because the server infers it, while responses always include it. What she sends and what she gets back differ like this:

```json
{ "name": "web_search", "enabled": true }
{ "name": "web_search", "type": "web_search", "enabled": true }
```

Her test should expect `type` in responses. Every entry takes `enabled` and `permission_policy`, and entries for `web_search` and `web_fetch` accept web settings on top of those, such as `allowed_domains` and `blocked_domains`.